`anthropic.Message{}`, an empty message, is the starting value for `message.Accumulate(event)` in the Anthropic Go SDK. `Accumulate` merges a single Claude API stream event into that message, so it runs once for every event that the loop reads. Its return value is an error, which the code should check each time:

```go
message := anthropic.Message{}
for stream.Next() {
	event := stream.Current()
	err := message.Accumulate(event)
	if err != nil {
		panic(err)
	}
}
```

The `stream` here comes from `client.Messages.NewStreaming`.